**Case study: planning a release review across forty files**

A maintainer wants Claude Managed Agents (beta, header `managed-agents-2026-04-01`) to review a release: forty changed files, a security pass, refreshed docs and one difficult architecture question. Multiagent coordination suits this kind of job, because it is meant for complex tasks that cross a variety of surfaces or break into well-scoped pieces serving a single goal. She maps each piece to a pattern.

*The forty files: parallelization.* The files can be analyzed independently, so the work fans out simultaneously and the lead agent, the one the session runs, synthesizes what comes back. Searching several sources at once follows the same pattern.

*Security and docs: specialization.* She creates a security agent and a documentation agent, each with a focused system prompt and tools, so that the lead does not carry every capability itself.

*The architecture question: escalation.* A subset of complex subtasks can go to a more capable agent or model. She wants a model's guidance, which means giving the session an advisor. The advisor has its own key in the `multiagent` block and does not go in `subagents.predefined_agents`:

```json
{
  "multiagent": {
    "type": "multiagent_20261001",
    "advisor": { "type": "enabled", "model": "<model id>" }
  }
}
```

Only the primary thread, the session-level event stream where the lead works, can consult the advisor, and it does so mid-turn. On Amazon Bedrock this plan would not work as written, since advisor models and the `multiagent_20261001` type are unavailable there.

*One fact shapes all four pieces.* Each agent has its own session thread, an event stream with a separate conversation history, but the sandbox, filesystem and vault credentials are common to all. The documentation agent therefore works on the same files as the security agent without sharing its conversation.